**Our ops lead doesn't write code. Can she set up Anthropic's organization webhooks for key and bucket failures herself?**

Yes, provided she has the `admin` organization role. As an alternative to the Admin API, the Claude Console manages organization webhook endpoints for two groups of events: encryption key events and customer-owned storage events. She should open the Webhooks page at platform.claude.com/settings/webhooks and use the **Organization** tab.

Warn her about the signing secret, the value your receiver uses to verify that deliveries are real. The Console displays it only once, when she creates an endpoint or replaces its secret, so it needs to be stored securely at that moment. Organization webhooks are in beta on the Claude API and must be turned on for your organization.